Running on a Haiku model leaves two IDs that can use Skills: `claude-haiku-5-5` and `claude-haiku-4-5-20251001`. Sonnet offers four, namely `claude-sonnet-4-6`, `claude-sonnet-5`, `claude-sonnet-5-5`, and `claude-sonnet-5-6`. Opus has seven: `claude-opus-4-5-20251101`, `claude-opus-4-6`, `claude-opus-4-7`, `claude-opus-4-8`, `claude-opus-5`, `claude-opus-5-5`, and `claude-opus-5-6`. Together they are the models from these three families supported for Agent Skills through the Claude API, which extend Claude with folders of instructions, scripts, and resources.